The pitch-deck skill, which Anthropic publishes in the Pitch Agent plugin of its financial-services GitHub repository, condenses template population into one principle: "The placeholder tells you WHAT to create, not HOW to format it." It contrasts the template as input with the finished slide as output. Colored instruction boxes with guidance text are removed or reformatted. "[Insert data here]" text gives way to actual data with clean formatting. A description of what a table should contain becomes an actual table object with rows and columns, and body text changes to dark text on a light background.